**Q: Has anyone made games or teaching tools with Claude's interactive artifacts?**

Both appeared among early projects. Anthropic's article of July 25, 2025, "Build and share AI-powered apps with Claude," reported that early users had already built AI-powered games with NPCs (non-player characters) that remember conversations and adapt to player choices. It also reported learning tools that adjust to individual skill levels and provide personalized tutoring. These were interactive artifacts, meaning apps that Claude writes in the Claude app and that interact with Claude through an API while someone uses them.